To have Claude work only from Claude Code's standard software engineering system prompt, with no style instructions added, use the Default style. It is the state Claude Code begins in, with no output style chosen. After trying a style such as Concise or Explanatory, you can return to it like any other option, because `default` shows up in the list that `/output-style` displays.